The "Fast Decision Tree" of the Zoom plugin's Meeting SDK Windows runbook ends with an entry on events: "Random event behavior -> listeners attached multiple times or detached too early." Listeners are the handlers that a Zoom Meeting SDK app registers to receive events. The runbook is a preflight checklist in a partner-built Claude plugin, found in Anthropic's `knowledge-work-plugins` GitHub repository.